**Three ways to organize plugin agents, compared**

When a task arrives, Claude Code evaluates the capabilities of agents and selects one. This differs from a command, which runs when the user types a slash command that Claude Code looks up and executes. Both activation paths are described in component-patterns.md, a reference in the plugin-structure skill of Anthropic's plugin-dev plugin. The same file gives three patterns for dividing the files in a plugin's `agents/` directory.

| Pattern | Dividing principle | Example files | Suited to |
|---|---|---|---|
| Role-based | The agent's primary role | `code-reviewer.md`, `test-generator.md`, `documentation-writer.md`, `refactorer.md` | Distinct, non-overlapping roles; clear responsibilities; agents that users invoke manually |
| Capability-based | Specific capabilities | `python-expert.md`, `typescript-expert.md`, `api-specialist.md`, `database-specialist.md` | Technology-specific agents; a focus on domain expertise; automatic agent selection |
| Workflow-based | Workflow stage | `planning-agent.md`, `implementation-agent.md`, `testing-agent.md`, `deployment-agent.md` | Sequential workflows; stage-specific expertise; pipeline automation |

The first two patterns differ in how an agent is expected to be reached. The reference pairs role-based organization with manual invocation by users, and it pairs capability-based organization with automatic selection. They also differ in what a filename expresses: a role-based file names a job, such as reviewing or refactoring code, while a capability-based file names a field, such as Python or API design.

The workflow-based pattern adds order. It has one agent per stage, and the example set runs from planning through coding and testing to deployment.